**503 versus 529 when the service is overloaded**

Retry logic written for Claude Platform may look for status 529 to detect a temporary overload. That check would miss an overload when triggering a Claude Code routine over HTTP, because the experimental routine fire endpoint answers 503 in that case. A routine is a saved prompt, repositories and connectors on Claude Code on the web. A 503 from this endpoint calls for a short wait and then another attempt. Both statuses, 503 here and 529 on Claude Platform, carry the error type `overloaded_error`.